The spreadsheet produced by `/tabular-review`, a skill in Anthropic's corporate-legal plugin, pairs each data column with a hidden source column that contains the supporting quote and its location in the document. Cell comments in Excel, or notes in Google Sheets, sit on the visible column and show the quote on hover. Cells are color-coded by state: white means answered, yellow means `unclear` or `needs_review`, and gray means `not_present`, the state for a clause that is not in the document.